**Keeping an agent's stored notes useful and safe**

Passwords, API keys and PII should never be written into an agent's persistent notes, and neither should an indiscriminate record of everything that happened. What deserves saving is patterns relevant to the task, not a history of the conversation. Clear directories and descriptive file names keep those patterns organized, while periodic review and cleanup stop the collection from growing without bound. These are the management practices for files created through the Claude API memory tool, `memory_20250818`, as given in the Claude Cookbook tutorial for Claude Sonnet 4.6 (May 22, 2025, memory in beta).